**Keeping a Claude Code process in reserve for a future session**

An application can have a Claude Code process running before it knows which session that process will belong to. The unassigned process is called a spare, and it becomes attached to a specific session when the application calls `claim()` on it with a prompt and a working directory. In the TypeScript Agent SDK, spares come from `prewarm()`, an alpha function that needs v0.3.282 or a later release.

```typescript
import { prewarm } from "@anthropic-ai/claude-agent-sdk";

const spare = await prewarm();
// Once the session is known
const claimedQuery = spare.claim({
  prompt: "Hello",
  options: { cwd: "/path/to/project" },
});
```